Two weeks before the spring shipping rush, the infrastructure developer at a greenhouse-sensor maker wants to know how well the company's Claude setup is secured. She hesitates to run any kind of review, because a tool that "hardens" things might switch settings while the team is busy.

Security posture, found in claude.ai under Organization settings, fits this case because it only reports. It compares the organization's Claude settings with Anthropic's recommended security controls. A control is one recommended setting or practice, single sign-on for example. Security posture works through its list of controls and assigns each a result: Passed, Failed, Not attested, or Descriptive. No setting is altered along the way. The developer opens Organization settings, selects **Security posture** in the sidebar, and reads the results without any effect on the company's configuration.